**Briefing: the AdisInsight plugin in the Claude marketplace**

AdisInsight is a plugin listed in the Claude marketplace, and it comes from Springer Nature. Its page is at https://claude.com/marketplace/plugins/adisinsight, where an "Add to Claude" link opens in a new tab.

The listing describes the plugin in one line: "AdisInsight MCP server by Springer Nature for drug development pipeline, clinical trials, and deals intelligence". That line gives three pieces of information.

- **What kind of thing it is.** AdisInsight is described as an MCP server. MCP stands for Model Context Protocol, and an MCP server is a service that an AI application such as Claude connects to for outside data or tools.
- **Who provides it.** Springer Nature is named as the company behind the server, so the plugin is a Springer Nature offering that appears in the Claude marketplace.
- **What it covers.** Three subjects of intelligence are named. The first is the drug development pipeline, the second is clinical trials, and the third is deals.

Taken together, these points place AdisInsight among plugins concerned with drug development. A reader who sees the name in the Claude marketplace can identify it as Springer Nature's MCP server for pipeline, trial and deal intelligence.